**Analytics for the new projects experience in C#**

A beta analytics list covering projects in the new projects experience reached the Anthropic C# SDK on 2026-12-03. The release of that date also recognized a new error code, `organization_url_fetch_disabled`, and improved performance by having structured output text parsed only a single time inside `Parsed()`. Its version number was 13.17.0.